**I've been typing @Claude on every single follow-up in Slack. Is that actually required?**

No. With Claude Tag, which is Claude working in your Slack workspace, the mention matters most in a channel, where `@Claude` guarantees you a response. Two places reach Claude without it. The first is a one-to-one DM with Claude, where every message you send goes to Claude. The second is any thread that Claude is already in, because Claude reads every reply posted there. In practice, you mention `@Claude` to hand over a task in a channel, and after that you can write plain replies in the thread to add details or redirect the work.